A ski resort's lift-status chatbot has run on Claude since the summer of 2025. Before the season opened, a developer filed a ticket to "rename everything Anthropic to Claude" in the deployment config, including the environment variables, request headers and API host, because the websites had all changed names.

That ticket can be closed without a commit. On September 16, 2025, Anthropic unified its developer offerings under the Claude brand, and the change covered naming and URLs across the platform and its documentation. The developer interfaces stayed as they were: API endpoints, headers, environment variables and SDKs were not altered. Existing integrations such as the chatbot kept working with no code changes. The only things worth updating from that consolidation are human-facing references, such as the names and web links in the team's notes.